**Three ways an approval attempt ends badly**

The person may decline or be unable to approve, `auth.claude.com` may fail, or the `request_uri` may be expired or spent. In the Claude Platform OAuth beta, the last case shows an error page with no redirect, so start over with a new pushed authorization request. The first two reach your redirect URI as the RFC 6749 codes `access_denied` and `server_error`, the latter meaning ask the person to try again. Such redirects carry the query parameters `error`, `error_description`, `state`, and `iss`.